Diego's language-tutoring app quietly corrects typos in a learner's earlier messages before resending the chat to Claude Mythos 5.2. He expects the edit to pass unnoticed, but the Messages API answers with an error.

An error is the default result under preserved thinking. For affected accounts and models, the API returns one if the system prompt, tools, or messages preceding a prior thinking block have been modified. A thinking block is the encrypted record of reasoning that Claude may produce before answering.

All API accounts are affected on Claude Mythos 5.2 and Claude Fable 5.2. On Claude Fable 5.1, Opus 5.5, Sonnet 5.5, and Haiku 5.5, only accounts created on or after August 31, 2026 (00:00 UTC) are.

Diego can resend the earlier messages as they were. Opting in to drop the affected blocks also lets requests through, but it can significantly increase output tokens and is meant as a stopgap.